**`items.initial_events.system_message.content`**

In the `anthropic_beta_deployments` data source of the Anthropic Terraform provider, `items.initial_events.system_message.content` is a read-only list of system content blocks to append. It belongs to `initial_events`, the events that each session receives immediately after creation. The list is text-only. Every block carries a `text` attribute, and inside that attribute a second `text`, a String, holds the text content itself.

```text
items.initial_events.system_message.content            (Attributes List)
items.initial_events.system_message.content.text       (Attributes)
items.initial_events.system_message.content.text.text  (String)
```